A team that wants agents on a self-hosted Claude Managed Agents sandbox to see their memory stores (public beta, persistent text documents shared across sessions) has to choose the right worker. Stores are not mounted by the worker in the `ant` CLI. Downloading the attached stores and keeping them synchronized is the job of the worker that ships in the Python, TypeScript and Go SDKs, named `EnvironmentWorker`.